**Comparison: The Data Retention Exemption and EFS, Side by Side**

Two separate benefits can follow when Anthropic approves a company that applied through a software vendor's link to the Verification Portal, Anthropic's program application site. Both concern the requests that the company sends to Claude through that vendor's product. One is a data retention exemption. The other is Enterprise Frontier Safeguards (EFS), which is in beta.

| | Data retention exemption | EFS |
| --- | --- | --- |
| Effect | Covered Models, the models that require data retention, run under the vendor's Legacy zero data retention (Legacy ZDR) | The company's requests get EFS |
| Needed from the vendor | Legacy ZDR, plus completion of its own steps with Anthropic | Support for EFS |
| Cyber Verification Program | Its requests aren't covered | Can be combined with EFS |

The last row is the easiest to confuse. A company may pair the Cyber Verification Program with EFS, yet that program's requests get no exemption from data retention. Some other Anthropic access programs can't be combined with EFS at all, which is why a company should report the programs its organizations use to its account team or to Anthropic support.

Scope is shared. Approval through a vendor reaches only the company's internal use, and the applicant confirms this in the application. EFS in general carries an internal-use limit too, lifted only if Anthropic approves the company to offer EFS to its customers.

EFS through a vendor also brings duties for the customer. The company holds its own bucket and key, set up with the vendor's help, and its team reviews every Safety Case. Enterprise Data Controls doesn't apply to requests that pass through the vendor.